# Annotated script: one baseline default across all organization marketplaces

An administrator of a Claude Enterprise organization wants every organization marketplace to start from `not_available`, leaving individual plugins to be opened up through their own installation settings. This Python SDK script uses the Plugins API with an Enterprise Admin API key that holds `read:plugins` and `write:plugins`.

```python
client = anthropic.Anthropic()

marketplaces = client.organization.plugin_marketplaces.list(owner_type="organization")  # (1)

for marketplace in marketplaces:  # (2)
    updated = client.organization.plugin_marketplaces.update(  # (3)
        marketplace.id,
        default_installation_preference="not_available",  # (4)
    )
    print(updated.id, updated.default_installation_preference)
```

**(1)** Without the filter, the list mixes in members' personal marketplaces, and updating one of those fails with `403`. The other `owner_type` value is `user`; `source` can narrow the list too. Order is `created_at` descending, and `limit` may be anything from 1 to 1,000.

**(2)** Empty marketplaces are listed, so the loop reaches them before their first plugin. The library marketplace is the gap: it shows up only once something has been created in it, in claude.ai or through the API. Rerun the script after that happens.

**(3)** This sends `POST /v1/organizations/plugin_marketplaces/{marketplace_id}` and gets the marketplace back. `manual` and synchronized marketplaces both accept it. Any plugin with no organization-wide setting of its own, present or future, then reports the default as `organization_installation_preference`.

**(4)** Reruns are harmless, since writing the stored value again changes nothing. The first run is less quiet than it looks. A marketplace whose default was never set already reports `not_available`, but no setting is stored behind that value, so this write registers as a real change there.